The brand-review skill in Anthropic's Marketing plugin includes a tone-by-channel guide that covers sales, support, press and product messaging. For sales collateral it recommends a confident, benefit-driven, specific tone. Support or help docs should be clear, patient and step-by-step. A press release should be formal, factual and newsworthy. Error messages should be empathetic, helpful and blame-free, as in the skill's example, "Something went wrong on our end. We're looking into it."